**Q: The Claude Security plugin for Claude Code strips secrets from its output, so I can pass a report along without checking it, can't I?**

A: Look over the files before you share them. Once they are written, an agent replaces each credential value it finds in the report, the JSONL file and the SARIF log with `[REDACTED]`, but this is a model's best effort and not a guarantee. If the redaction fails, or the agent reports a file it could not clean, the scan says so. Separately, the JSONL and SARIF outputs don't quote the source line of a hard-coded credential finding, because that line is the credential. They locate such a finding by file, line and symbol.